A technical lead at a car parts distributor browses Anthropic's commerce agent repository for Claude and finds no version written for a trade like hers. She asks a colleague whether that rules her company out.

It does not. Four reference implementations, which are worked examples for particular industries, ship with the repository: retail, travel, telecom, and entertainment. Anthropic's Claude for commerce page describes all four as starting points and says the agent pattern isn't limited to any of them. She can fork the repository, begin from whichever of the four seems closest to her business, and adapt it. The repository's Claude Code plugin is there to wire the blueprint to a company's own catalog. One condition applies to whatever she produces: the blueprint is an open reference implementation that Anthropic doesn't maintain, and her company owns what it builds from it.